**Q: After I @-mention Claude Tag in a channel, where should I look for its answer? I assumed it would post a new message in the channel.**

Look in the thread under your message. After an @-mention in a channel, Claude Tag first reacts with an emoji to show it picked the message up, and then takes one of two paths, both in that thread.

It can answer there directly. When the request needs investigation, tools, or a longer exchange, it starts a working session in the thread instead. You can tell a working session has started because a working indicator with a **Stop** button appears at the bottom of the thread.